An IT administrator, Henrik, rolled out Claude Code updates to developer machines during the workday. His standing advice was to quit and relaunch afterward, since developers with a window still open found that unattended jobs failed until Claude Code was restarted.

The cause lay with the supervisor, the part of Claude Code that starts and restarts the processes of background sessions (conversations running without a terminal attached, managed in the research-preview agent view). In v2.1.208, a process whose own binary had been replaced by an update became able to still start the supervisor, using the installed `claude` launcher or the newest version on disk, instead of failing until a restart.

That release also covered machines with mixed versions. It ensured that a supervisor running an older version never restarts an idle session started by a newer version onto its own older binary.